**One of my fallback models never ran on a threaded conversation. Can I force it?**

*Hi all! I use message threads with the Claude API and the server-side fallback beta. The response came back refused, and the model I expected to step in isn't among the attempts.*

The thread is a possible cause. When a request is on a message thread, the API might skip a fallback model, and the response can then remain a refusal.

To fall back to the skipped model, send the full conversation without a thread, keeping `fallbacks` and the `server-side-fallback-2026-07-01` beta on the request. Afterward, check `usage.iterations`, which lists each model that ran, in order, to confirm the model was tried.